Searching and browsing APIs, agents, Model Context Protocol (MCP) servers and large language models from a single place is a capability claimed in MuleSoft's plugin listing in the Claude marketplace. The listing's wording is "Search and browse APIs, agents, MCP servers, and LLMs in one place." Within the MuleSoft MCP server, this capability belongs to the key feature named Discover.